**Changing the hosting option for Claude in Microsoft Foundry: new endpoint and credentials required?**

Only if you create a new Foundry resource. Migrating between Hosted on Azure (inference on Azure infrastructure) and Hosted on Anthropic (inference on Anthropic infrastructure) means creating a new deployment, and you choose where it lives:

- **Same Foundry resource:** the endpoint URL and authentication stay as they are.
- **New Foundry resource:** update the application's endpoint and credentials so they point to the new resource.

In both cases, the application must pass the new deployment name in the `model` parameter. With the Python SDK's `AnthropicFoundry` client, the resource name is set by the `resource` argument, so that value changes when you use a new resource.